The `/analyze-bond-rv` command of the LSEG Financial Analytics Plugin runs a six-step workflow for bond relative value analysis:

1. Gather the bond identifiers from the user.
2. Price the bond or bonds with `bond_price`.
3. Get the risk-free yield curve with `interest_rate_curve`.
4. Get the credit spread curve with `credit_curve`.
5. Run scenario analysis with `yieldbook_scenario`.
6. Synthesize the report.

Four of the steps call an LSEG tool, while the first collects input and the last assembles the results.